**WebFetch in Claude Code seems to give up on connecting to a sluggish host after about ten seconds. Is there a way to lift that?**

On Claude Code v2.1.359 or later there is. Setting a value for `CLAUDE_CODE_WEBFETCH_SILENCE_MS` removes a 10-second connection limit on the WebFetch tool. The variable's main job is different: it sets the maximum milliseconds WebFetch waits with no data before failing. Removing the connection limit comes from setting a value, so you can use the same `30000` that is already the default silence limit:

```bash
export CLAUDE_CODE_WEBFETCH_SILENCE_MS=30000
claude
```

Check your version first. The variable itself works from v2.1.333, but the removal of the 10-second limit applies on v2.1.359 or later.